**A stop reason for an exceeded context window in Java**

An exceeded model context window got its own stop reason in Anthropic's Java library on 2026-07-23. Code that branches on why a response stopped had one more value to account for after release 2.51.0 of the Anthropic Java SDK. The value is spelled `model_context_window_exceeded`.